Samuel is an accountant in Atlanta with a roster of small-business clients. Much of his month goes to sorting transactions and checking statements, and he wants Claude to share that load. His firm also uses Intuit Accountant Suite, and he wonders whether one add-on covers everything.

There are two separate plugins. The Intuit QuickBooks plugin in Claude can be used by accountants for routine client work, like categorizing transactions and reconciling statements. Intuit Accountant Suite has its own plugin, which is in beta and available in the United States. To add that one, Samuel opens Plugins at claude.ai/plugins and searches for "Intuit Accountant Suite." To add the QuickBooks plugin, he searches for "QuickBooks" and selects "Intuit QuickBooks"; on a Team or Enterprise plan, an Owner or Primary Owner must add that plugin and its connector first.